Five things mark an AWS account or Google Cloud project as protected in a self-hosted Agent Proxy setup for Claude Code: it hosts the proxy, a runner, or the orchestrator, or it has the proxy's cloud identity or the proxy's secrets. In any such account or project, the rights to change VMs, to read disks, and to deploy or run code must be withheld. Since sessions can by default use its permissions on the hosts its secrets file entry lists, the one to withhold them from is the proxy's own cloud identity.